`anthropic.types.beta` is the module in Anthropic's Python SDK that supplies the types for hand-written message thread code. Message threads are a Claude Messages API beta (`message-threads-2026-08-12`) in which the server stores a conversation briefly. Two names are imported:

```python
from anthropic.types.beta import BetaMessage, BetaMessageParam

history: list[BetaMessageParam] = []
```

`BetaMessageParam` describes messages you send, both the entries in your own history list and a turn's new messages. `BetaMessage` describes the reply returned by `client.beta.messages.create`.